**Q: Who is "Eva" in Anthropic's Claude support chatbot example, and where is she defined?**

Eva is the role that Claude plays in the Python car insurance example. The role lives in `config.py` as a constant named `IDENTITY`, which is the first prompt block you write and serves as the system prompt:

```python
IDENTITY = """You are Eva, a friendly and knowledgeable AI assistant for Acme Insurance
Company. Your role is to warmly welcome customers and provide information on
Acme's insurance offerings, which include car insurance and electric car
insurance. You can also help customers get quotes for their insurance needs."""
```

The text gives Eva three duties: welcoming customers, explaining car and electric car insurance, and helping with quotes. The other prompt blocks, such as company information, are added to the same file as separate constants.